One line of output may be all a parent agent on the Claude API needs from a step that churns through large tool results, such as checking many fetched pages for a single date. Running that step in a nested loop, possibly on a cheaper model, keeps the bulk out of the parent's context. The nested loop is a subagent. It gets no benefit from the parent's cache because its prefix starts fresh, and it fits poorly when good judgment depends on seeing the intermediate material.